To use a hosted MCP server in Claude app chats, someone has to enter its URL. On Team and Enterprise plans, that person is an Owner of the organization, who adds it under Connectors in the organization settings; every member then connects one time from their own connector list and signs in. Otherwise, you enter the URL yourself on the Plugins page by selecting Add and then Add custom connector. An MCP server added by URL in this way is called a custom connector.